`passed` in claude.ai Security posture is not proof that a control (a recommended setting or practice) is implemented. The result also covers accepted risks. When an attestation with the value `accepted_risk` is in effect on an automatic or manual control, the control counts as `passed`. Yet that attestation is a person's statement that the control is not in place and that the organization accepts the risk.